`already_registered` is a `check` value that the Admin API's activate request can return for External Storage on Amazon S3, meaning a bucket registered as customer-owned storage for Enterprise Frontier Safeguards (EFS, in beta). When `error.details.failed_checks` holds one object with this value, either another Anthropic organization has used part of this setup, or the bucket name is in use in a different AWS account. External Storage that belonged to a deleted organization can still count as one of these uses.